The engineer behind a recipe-planning app collects prompt tips from forum threads and pastes them into one long notes file. His app calls Claude Sonnet 5.6 (`claude-sonnet-5-6`) for meal plans and Claude Haiku 5.5 (`claude-haiku-5-5`) for tagging ingredients, and he cannot tell which tips apply everywhere and which were written for one particular model.

Anthropic's Prompting best practices guide answers both needs. It contains general prompting guidance for Claude models as well as model-specific prompting guidance. He can use the general material as the foundation for both the meal-plan prompt and the tagging prompt, then turn to the same guide for its model-specific advice when tuning each one. To try out his revisions, he can use the Claude Console at https://platform.claude.com/, where prompts are crafted and tested directly in the browser.